**Reply to a colleague starting a Claude prototype**

Hi Tomás,

You asked for a starting point and for the basic facts about the Claude Messages API. Begin with this Python SDK call:

```python
message = anthropic.Anthropic().messages.create(
    model="claude-opus-5-6",
    max_tokens=1024,
    messages=[{"role": "user", "content": "Hello, Claude"}],
)
print(message)
```

What comes back is a message with the `assistant` role, and its `content` is an array along the lines of `[{"type": "text", "text": "Hello!"}]`.

Your second call is where prototypes tend to go wrong. The API is stateless by default, so a request containing only your follow-up question starts from nothing. Send three things in `messages`, in order: the original greeting, the first response's `content` copied without edits into an `assistant` message, and then the new `user` message. Every later turn extends that list and sends all of it again.

On hosting, you aren't limited to the Claude API. The Messages API is also stable on Microsoft Foundry, on Claude Platform on AWS, on Amazon Bedrock and Amazon Bedrock (bedrock-runtime), and on Claude Models on Google Cloud, which comes in an Anthropic managed form and a Google managed form.

You also asked what the ZDR label means. It stands for zero data retention, and standard API calls for generating Claude responses are eligible for it. The eligibility has a condition attached: restrictions apply to Covered Models. If you repeat the statement in your project notes, include that condition with it.

Best,
Ingrid